**Reading the `400` after Claude Tag refuses a reply mode**

A `400` for a refused `reply_mode` in the beta Claude Tag API for Claude Enterprise organizations comes in two forms. If the request only tried to change an existing Slack channel or workspace, no `error_code` appears. If the same request also set the channel up, for example while asking for `thread` in a channel where Claude has never been used, the response carries a code. That `error_code` is `slack_channel_set_up_settings_refused`.